**Q: The platform features table marks computer use as ZDR and HIPAA eligible. Does that carry over to Claude Managed Agents?**

It doesn't. The platform features eligibility table lists features that relate to both the Messages API and Claude Managed Agents, some available in only one of the two, but its ratings describe the Messages API. The "Yes" values for the computer use tool apply to `/v1/messages` requests.

Claude Managed Agents has a separate rule: none of its features are eligible for legacy zero data retention (Legacy ZDR) or for HIPAA readiness. The single exception is self-hosted Managed Agents under Legacy ZDR, and it doesn't extend to HIPAA readiness. The Claude Managed Agents row in the Managed Agents features table has the details.